**Is `anthropic.access` some reserved scope that Anthropic provides? And what makes my Okta service app allowed to ask for it?**

The name is only an example, and the scope lives in Okta. When a service app requests a JWT with `client_credentials` to exchange for a Claude API token (Workload Identity Federation), Okta rejects the request unless it includes a granted scope.

Two things must be true on your custom authorization server. First, at least one scope that the service app can request has to exist there, for example `anthropic.access`. Second, an access policy on that server needs at least one rule allowing your service app to request that scope. The token request then names it, as in `"scope": "anthropic.access"`.